# Tightening Bash in Claude Code from the Enterprise Admin Console

Claude Code can run Bash commands inside a sandbox. The JSON on the Enterprise Admin Console's **Claude Code** page can make that sandbox stricter, but it has no way to switch it on. Three other things can: the console's **Allowed egress hosts** field, the computer's managed settings, or a developer's own settings. Until one of them does, the sandbox keys in the JSON have no effect.

With the sandbox running, Claude Code reads three lists from the JSON: `sandbox.filesystem.denyRead`, `sandbox.filesystem.denyWrite`, and `sandbox.network.deniedDomains`. Two further keys, `sandbox.allowUnsandboxedCommands` and `sandbox.autoAllowBashIfSandboxed`, count only when set to `false`.

The last key interacts with permission prompts. Suppose `permissions.ask` holds a `Bash` rule without a pattern, written `Bash` or `Bash(*)`. A developer who sets `sandbox.autoAllowBashIfSandboxed` to `true` stops that rule from asking about sandboxed commands. Setting the key to `false` in the console's JSON keeps the prompt in place:

```json
{
  "permissions": { "ask": ["Bash"] },
  "sandbox": {
    "autoAllowBashIfSandboxed": false,
    "allowUnsandboxedCommands": false
  },
  "env": { "CLAUDE_CODE_DISABLE_BACKGROUND_TASKS": "1" }
}
```

The `env` block adds more controls. Variables that turn off a feature or telemetry to Anthropic, including `CLAUDE_CODE_DISABLE_BACKGROUND_TASKS` and `DISABLE_TELEMETRY`, apply at `1` or `true`. Timeouts and size limits, for example `BASH_MAX_TIMEOUT_MS`, apply as whole numbers. `OTEL_RESOURCE_INCLUDE_HOST`, which adds the computer's name to OpenTelemetry data, is accepted in both directions: `1` or `true`, and `0` or `false`.